**Q: If the use-case triage in the privacy-legal plugin says we need an assessment, does it tell us what has to be done before launch and by whom?**

Yes. For a PIA REQUIRED or DPIA MANDATORY result, the use-case-triage skill in Anthropic's claude-for-legal repository has Claude produce a table of conditions before proceeding, with columns for requirement, owner and a done checkbox. (PIA means privacy impact assessment, and DPIA means data protection impact assessment.) The template's example rows are a PIA in full DPIA format, a legitimate interest assessment if that is the basis, consultation with the data protection officer (DPO) on the DPIA mandatory track, a vendor data processing agreement (DPA), a privacy policy update before launch, a consent mechanism built and tested, and a data subject rights process that covers the new data category.